A data-analysis notebook assistant spends most turns on light questions, then occasionally faces a hard modeling task deep in a long conversation. The developer wants more effort for that task without paying to reprocess the history on the Claude API.

Changing top-level `effort` invalidates the messages tier of the prompt cache. Placing the change in a system message inside `messages[]`, after the cached prefix, preserves it. The message has this shape, with the desired level as the value:

```
{"role": "system", "content": [], "output_config": {"effort": ...}}
```

This form is in beta behind `mid-conversation-output-config-2026-07-01`. It is available on Claude Fable 5.2, Claude Mythos 5.2, Claude Fable 5.1, Claude Mythos 5.1, Claude Opus 5.6, Claude Opus 5.5, Claude Opus 5, Claude Sonnet 5.6, Claude Sonnet 5.5 and Claude Haiku 5.5 (thinking on only). Elsewhere, pin effort per route.